`mcp_server_url` on a `wag` credential takes the MCP server's `https` URL, as declared on the agent. The credential sets up workload authorization grants (WAG), the request-only Claude API beta through which a Claude Managed Agents agent calls an MCP server as itself. Two things must already be true: the agent declares that server, and the server supports WAG. Confirm support in the server's documentation, or, if you run the server yourself, make it accept the grants.

```json
{"type": "wag", "mcp_server_url": "https://mcp.example.com/mcp"}
```